**Decision Guide: Buying Claude Through a Claude Partner Network Reseller or Another Channel**

Anthropic's reseller program for the Claude Partner Network, which launched in Japan and Korea, gives businesses an additional way to buy Claude. These questions help place a purchase.

**1. Is the need to buy Claude, to build with it, or both?**
Resellers sell Claude to their customers and hold the commercial relationship. Services partners help customers deploy and build with Claude. Because many partners do both, a single partner may cover the two needs.

**2. Does local billing matter?**
A partner in the reseller program sells Claude directly to its customer under one contract and one invoice, in the local currency. A business that wants that arrangement has a reason to look at a reseller.

**3. Does the business have committed cloud spend?**
Partners in the program can resell Claude on Amazon Bedrock. They can build with the architecture that works best for them, and they can allow customers to use their committed cloud spend.

**4. Does an existing channel already fit?**
The reseller program does not replace other routes. Businesses can still buy Claude in these ways:

- directly from Anthropic
- through Amazon Bedrock
- through Google Cloud
- through Microsoft Foundry

For a partner weighing the same program from the other side, reselling adds another way to serve the customers it has.